The Python SDK's `delete` method for Claude Tag Bundle credentials takes the credential's ID and the Bundle's ID. It is part of the Claude Tag API (beta, Claude Enterprise organizations only) and works on any credential that isn't read-only. Read-only credentials, such as ones of a type that the API can't add, have to be deleted in claude.ai. Deletion can't be undone.

```python
client = anthropic.Anthropic()

deleted = client.beta.organization.claude_tag.bundles.credentials.delete(
    "apc_01SvpyRQK3nN6eH9uhRA7n1q",
    bundle_id="capp_011CZkZjLP1cWxj5EtMmdgbq",
)
```